When an AI system interprets a financial question and computes the answer in a single step, the model itself generates the numbers, and a model can make mistakes. The traditional alternative has a different gap: analytics tools pull data but cannot interpret a freeform question or break it into steps. Both gaps matter because figures in research reports, deal pitches and regulatory filings all need to be verifiable against source documents. This account of the problem comes from Anthropic's article "How Kepler built verifiable AI for financial services with Claude."